**The message icon in the Claude Help Center**

The message icon in the Claude Help Center is a way for Claude API users to contact Anthropic's Support team. It sits in the bottom right of the Help Center, and clicking it is the step a user takes to get in touch. It is one of two contact routes for API users, the other being "Get help" in the Claude Console.